`CLAUDE_CODE_SYNC_PLUGIN_INSTALL_TIMEOUT_MS` is a Claude Code environment variable holding a timeout in milliseconds. It bounds the stage of synchronous plugin installation that includes adding marketplaces. Synchronous installation is what `CLAUDE_CODE_SYNC_PLUGIN_INSTALL=1` turns on for `-p` runs. Once the timeout is exceeded, Claude Code moves on to loading plugins from the marketplaces added so far. Left unset, Claude Code waits until the stage completes.

```bash
export CLAUDE_CODE_SYNC_PLUGIN_INSTALL=1
export CLAUDE_CODE_SYNC_PLUGIN_INSTALL_TIMEOUT_MS=60000
```